**I swear I approved my test command in Claude Code yesterday, and today it's asking me all over again. Is it forgetting, or is this a bug?**

That's the default behavior. Permission approvals in Claude Code last only for the current session, so a new session asks again. There are three ways to make an approval persist:

- Pick "always allow" when the permission prompt appears.
- Add the pattern to `permissions.allow` in `.claude/settings.json`.
- Run `/permissions` and manage the rules interactively.

Choosing "always allow" happens right at the prompt that's bothering you, while the other two routes let you handle the rules in the settings file or through the `/permissions` command.